**Limited to your organization and the approval gap**

**Limited to your organization** is a value of **Who can link**, found on the **Settings** tab of a Claude Console OAuth app. To ready such an app for sign-up with Claude from a connector (beta), the developer opens it to other people. That step has a cost: until Anthropic approves the app, members who aren't test users can be stopped from signing in.